**Validate first, and expect expiry after ten minutes**

Ten minutes after issue, the signed JWT that an app receives from the beta sign-in with Claude feature has expired. The app finds the issue time in `iat`, the expiry in `exp`, and the earliest valid moment in `nbf`, while `jti` distinguishes this token from others with a unique ID. None of its claims should be relied on until validation is done. This JWT is the ID token.